Setup tokens have a limit that matters in multi-cluster installs of Claude Enterprise MCP tunnels: they don't allow several clusters to share one certificate authority (CA). With a setup token, the CA is created and added by the setup component of the tunnel stack. For a CA shared among clusters, use your own certificates instead. You then create the CA, an Owner or Primary Owner adds it in claude.ai, and the stack needs a connect token but no setup token.